**Missing clauses versus mismatched phrasing: ROUGE or BLEU?**

*Two complaints about our Claude lease summaries: one reviewer says content gets left out, another says the vocabulary isn't what a lawyer would use. One metric for both?*

Use one for each. For the first complaint, ROUGE scores measure overlap between the generated summary and an expert-created reference summary. ROUGE focuses primarily on recall, which makes it useful for evaluating content coverage.

For the second, look at BLEU scores. BLEU was originally developed for machine translation and can be adapted for summarization. It measures the precision of n-gram matches, meaning matching runs of consecutive words, between the generated summary and the references. A higher BLEU score indicates that Claude's summary contains phrases and terminology similar to the reference.